**Can I reuse our AWS `secret_store` block as a template for deployments on other providers? What changes?**

The shape carries over. On a self-hosted Claude Managed Agents server, each `secret_store` block, which points vault credential secrets at a secret manager, has a `type` and a `prefix`. The setting that locates the store differs by provider:

| `type` | Location setting | Example `prefix` |
|---|---|---|
| `aws_secrets_manager` | `region` | `cma-server/prod/` |
| `gcp_secret_manager` | `project` | `cma-server-prod--` |
| `azure_key_vault` | `vault_url` | `cma-server-prod--` |
| `hashicorp_vault` | `address` | `cma-server/prod/` |

For `project`, give the Google Cloud project ID and not its number. HashiCorp Vault also needs exactly one login method. Pick these values once per deployment: if you change `type`, `prefix`, `region`, `project`, or `vault_url`, or point `address` at another Vault, the server stops finding earlier secrets until the old values return.